**Q: Should the main agent just relay what a subagent tool concludes? And what if it has no way to look anything up?**

Step 4 of the skill in Anthropic's single-agent-loop-kit lets the main agent check the subagent's conclusion against data it can read cheaply before repeating that conclusion to the user. A main agent with no data tools has only the evidence inside the structured result to go on. In that case the skill says to leave it that way. Giving the main agent a data tool would be a second change, on top of replacing the handoff with a tool. The missing check gets listed under what you skipped.